During an outage, a ferry-timetable assistant fell back to a second Claude model and appended "Running in backup mode" to its system prompt. The line stayed after service recovered, and thinking blocks began to break.

The switch itself was harmless to the prefix check, the part of preserved thinking that verifies the conversation before a replayed thinking block is unchanged. The banner was the edit. A system prompt or tool list that is re-rendered at a switch and persists afterward is a real change, whether it is a fallback banner or a prompt keyed to whichever model answered last.

Breaks triggered this way are reported as `system_rerendered`, `tool_set_changed`, `tool_schema_changed` or `predecessor_missing`, the last arising from thinking stripped at the switch. Remove the banner from `system`, and keep `system` and `tools` the same where one model checks another's blocks.